VPC Service Controls affects how a project gets access to Claude Opus 5.6 on Claude Models on Google Cloud (Google managed). Its default behavior is to block data sharing, the setting that gives Anthropic access to prompts and responses for that model. A project under its protection has to file a support case with Google Cloud to have data sharing allowed.